`allowed_hosts`, the list of hosts that get a Claude Tag Bundle credential, must have between 1 and 100 entries. The credential's other two top-level descriptive fields have limits as well:

| Field | Purpose | Limit |
| --- | --- | --- |
| `display_name` | The credential's name | 255 characters |
| `path_prefixes` | The paths that get the credential | 8 entries of up to 128 bytes each |

The Claude Tag API (beta, Claude Enterprise organizations only) answers a request outside any of these limits with `400` and no error code.